**Q: ElevenLabs plugin for Claude: cost estimates only come after I've changed the agent, yes?**

No. The plugin's listing in the Claude marketplace says that you can "estimate LLM usage and cost before making changes." LLM stands for large language model, and the plugin's tools include one named `agents_calculate_llm_usage`. The estimate is one of several ways to examine your ElevenAgents voice and chat agents from a Claude chat. According to the listing, you can also review the agents' conversations, read transcripts and explore the topics that your agents handle. Together these let you look at what an agent has been dealing with, and at the estimated usage and cost, ahead of an edit.